The request in a conference-planning app goes through fine: Claude reads a speaker's email and the Python code gets a response object back. Now the developer is about to write a helper that hunts for the reply text and decodes it, just to reach the speaker's name and talk title.

That helper is unnecessary when using structured outputs, the Claude Platform feature that makes Claude's response follow a JSON schema sent with the request. In the Python SDK, a call to `client.messages.parse(...)` with `output_format` set to a Pydantic model exposes the parsed result at `response.parsed_output`:

```python
import anthropic
from pydantic import BaseModel


class Talk(BaseModel):
    speaker_name: str
    title: str


client = anthropic.Anthropic()
email = "Hi, Dana Ruiz here. My talk is called Mapping Old Rivers."

response = client.messages.parse(
    model="claude-opus-5-6",
    max_tokens=4096,
    output_format=Talk,
    messages=[{"role": "user", "content": f"Extract talk data from: {email}"}],
)

print(response.parsed_output)
```